**Q: Everyone at my firm "knows" how long our judge likes briefs. I gather the claude-for-legal skill won't go by that and looks up the actual rules. Do I have that right?**

You do. The brief-section-drafter skill in Anthropic's claude-for-legal repository tells Claude to research the forum's local rules and the judge's standing orders for length, formatting, citation and filing requirements, and not to rely on preferences. For length, it rules out relying on "what this judge usually wants" when the rule is checkable. The drafting notes must cite primary sources, meaning the local rule number or the standing order section. Claude is also told to verify that those rules are current, because local rules change.